The support lead at an internet provider asks a developer whether the new Claude-based ticket router can go live on Monday. The developer's honest answer so far is that it looks good. Readiness has a firmer test: run the solution over a set of test cases and compare its performance with success criteria and thresholds fixed beforehand.

In practice, the developer prepares tickets whose correct intent is known, sends each one through the function that calls the Claude API, and records whether the prediction matched and how many tokens were used. Those figures are held against the agreed bar. Example thresholds are 95 percent accuracy out of 100 tests, and an average 50 percent reduction in cost per classification across 100 tests compared with the current routing method. A shortfall shows that the prompt needs more testing and optimization.